A food bank coordinator works closely with her county on a meal program. She finds a funding notice that reads "Eligible applicants are units of local government" and wonders whether her tie to the county is close enough for the food bank to apply.

According to the go/no-go reference in the grant-rfp-writer skill of Anthropic's Small Business plugin, it is not. The reference says to read a solicitation's eligibility section literally, and it uses that same sentence as its example: those words exclude a nonprofit that partners with a local government. Eligibility is a hard stop in this guidance, so a single miss ends the bid.

Partnering is sometimes the answer, the reference adds, but it is a different bid with a different lead. The food bank cannot apply as itself, and any partnered application would have to be led by the county.